**`inference_geo` in a per-session `model` override**

An `inference_geo` value inside a per-session `model` override takes effect for that Claude Managed Agents session, pinning the geography that serves its model requests. Overrides replace the agent's `model` object in full, so one that omits `inference_geo` clears the agent's pin for that session. This override `model` value keeps a `"us"` pin in place:

```json
{"id": "claude-opus-5-6", "effort": "high", "inference_geo": "us"}
```